A developer is building an agent that migrates a large documentation site page by page. She worries that it has no sense of how much room is left in its working memory and will misjudge how much it can still take on.

Context awareness is the Claude API capability that matches this concern, and just two models have it: Claude Sonnet 4.5 and Claude Haiku 4.5. They track how much of their context window remains as a conversation proceeds, so they can plan long-running work against the actual leftover space without guessing at token counts. On both, the system prompt receives the total from the API:

```xml
<budget:token_budget>200000</budget:token_budget>
```

An update on remaining capacity follows each tool call. She enables nothing. Since Claude Sonnet 4.5 is retired on Anthropic-operated platforms, Claude Haiku 4.5 is her option for context awareness there.